`claude plugin validate`, when pointed at a Claude Code plugin marketplace, reads only the files inside the marketplace directory. A marketplace is a directory or repository whose `.claude-plugin/marketplace.json` file lists plugins and their sources. Because the command looks no further than those files, a passing result doesn't guarantee that the marketplace works. It can still fail when someone adds it to Claude Code, or when someone installs a plugin from it.